**Claude always asks before it touches my Drive files, right? I assumed every change needs my OK.**

Not always. With the Google Drive connector, some settings let Claude act without asking you first. In the **Auto** permission mode, for example, Claude can create files, and it can share, move, or trash the files it created, with no prompt.

If you want to approve each change, check your approval settings before you start. Where your message box has a **Permission mode** setting, select **Manual**, which can also read **Manually approve**; new conversations can start in **Auto**. Also open Google Drive in your connectors list and look at **Tool permissions**. Tools that make changes start at **Needs approval**, while **Always allow** lets Claude use a tool without asking.